**Every External Storage setup call fails in the Admin API**

*New to this. I'm trying to set up my own bucket for Enterprise Frontier Safeguards through the Admin API, and every single request errors out. Where do I start?*

Three conditions can make the Admin API requests that set up External Storage (customer-owned storage for Enterprise Frontier Safeguards, in beta) return an error. Go through them one by one:

1. **Access.** The requests fail until your organization has access to Enterprise Frontier Safeguards.
2. **Beta header.** A request that omits the beta header fails.
3. **Scope.** If you authenticate with an access token, it needs the `org:admin` scope.

Attach and detach requests missing the header give a different error, which says `inference_data_privacy` isn't a valid field.